Preparing for a meeting means pulling context from project docs, previous meeting notes and stakeholder info, then synthesizing it into a pre-read and an agenda, a process Anthropic's December 2025 article on skills and MCP servers calls tedious. In its example, a Notion connection over the Model Context Protocol (MCP) lets Claude search, read and create pages. Decisions about which pages to search, how outputs are structured and which sections appear come from Notion's Meeting Intelligence skill.